When did the agent's configuration last change? Darnell, who administers automation for a freight broker, is asked this after the summaries from a dispatch agent start to look different. He checks the creation timestamp, but it shows a date from months ago.

In the Claude Managed Agents beta on Amazon Bedrock, the field he needs is `updated_at`. It is a date-time on the agent object that says when that version of the agent was written. The field he looked at, `created_at`, records when version 1 was created and is the same on every version. In the example response for a newly created agent from `POST /anthropic/v1/agents`, the two match:

```json
{
  "created_at": "2026-03-15T10:00:00Z",
  "updated_at": "2026-03-15T10:00:00Z",
  "version": 1
}
```

Darnell reads `updated_at` together with `version`, which increments when an update changes the agent.